**Reading a plugin eval report without the suite files**

A teammate may receive only `report.html` from a `claude plugin eval` run of a Claude Code plugin and still need to know what Claude was asked and how answers were judged. The report includes that information: the case's prompt, plus the rubric or pattern behind every grader. It appears underneath the runs, in the parts titled Prompt and Graders.